Hana has a block of code highlighted in her IDE when she starts typing a general question into Claude Code. She doesn't want the highlighted lines sent along, and she has been switching back to the editor to deselect them first.

The prompt itself offers a quicker fix. Claude Code 2.1.271, released on September 14, 2026, changed the IDE selection indicator, the marker showing that a selection is included, to a pill that looks like this:

```
[⧉ …]
```

Deleting the pill with Backspace leaves the selection out of the message. If Hana does want Claude to see the code, she leaves the pill in place. The pill also wraps with the text, whereas the earlier indicator squeezed multi-line prompts, so her longer questions keep their room.